A complete issue in the Canopy project management app carries a key like "CAN-123", an `id` and a `reporterId`, with status defaulting to 'todo', sort order and time spent to 0, and resolution time optional; that Zod record is `IssueSchema`. An update can send any creation field plus four that creation lacks: `status`, `sortOrder`, `resolvedAt` and `timeSpent`, all optional. The Canopy build plan in Anthropic's archived `riv2025-long-horizon-coding-agent-demo` repository names that second shape `UpdateIssueSchema`.

```typescript
export const UpdateIssueSchema = CreateIssueSchema.partial().extend({
  status: z.string().optional(),
  sortOrder: z.number().optional(),
  resolvedAt: z.string().datetime().optional(),
  timeSpent: z.number().int().min(0).optional(),
});
```